If webhooks for a Zoom Team Chat integration are timing out, the recommended remedy has two parts: send the response quickly, and shift any long-running work into asynchronous jobs. That guidance is the entry for webhook timeouts in the deployment troubleshooting guide that ships with the team-chat skill of the partner-built Zoom plugin, found in Anthropic's knowledge-work-plugins repository.